Two conditions come before bulk-approving an idle event's calls in Claude Managed Agents (beta): the session has no custom tools, and it doesn't run in a self-hosted sandbox. If both hold, Python code in the tool confirmation handler's event loop can allow every ID in the event's `stop_reason` (held in `stop`):

```python
for event_id in stop.event_ids:
    client.beta.sessions.events.send(
        session.id,
        events=[
            {
                "type": "user.tool_confirmation",
                "tool_use_id": event_id,
                "result": "allow",
            }
        ],
    )
```

One risk remains with subagents. When the idle event outruns a call's own event on the primary stream, a 400 error can come back from `client.beta.sessions.events.send`.